**Q: Is keeping a list of live progress tokens only the MCP client's job, since the client creates them?**

It applies to both sides. Model Context Protocol (MCP) version 2026-07-28 says clients and servers SHOULD track active progress tokens, the string or integer values a client attaches as `progressToken` when it wants updates on a request.

This is a SHOULD-level recommendation, but it supports rules that are mandatory. A client's tokens must be unique across all active requests, which is easier to ensure with a record of those in use. A server may only reference tokens from an active request with an in-progress operation, and it must stop notifying after completion, so it benefits from knowing which tokens are still live.